**Add to memory versus the automatic memory copy**

**Add to memory**, in **Settings > Privacy > Import**, saves notes from a user's earlier cloud provider setup of Claude Desktop to their Claude account, rewritten in Claude's own words. It is separate from the automatic memory copy in a migration to Claude Enterprise. That copy, which runs only where Anthropic has turned on memory migration for the organization and `importThirdPartyHistoryIntoOrgUUID` is deployed, reproduces the notes word for word and places them in Claude Enterprise on the same computer.